**Worked example: the cost of reading ten contracts with Revalidata Contracts**

Suppose a new user wants an AI agent to pull the deadlines out of ten documents with Revalidata Contracts, a contract deadline reader in the Claude plugin marketplace. The stack holds four leases, two insurance policies, a mortgage, a purchase agreement, a construction contract and a loan modification.

**Step 1: check the document types.** All six kinds appear among those that the plugin's listing says Revalidata reads. The seventh kind it names, HOA (homeowners association) documents, is absent from this stack.

**Step 2: work out the price.** Revalidata Contracts charges nothing for the first 3 contracts and $0.50 for each one after that.

- Contracts 1 to 3 are free.
- Contracts 4 to 10 make seven paid contracts, and 7 × $0.50 = $3.50.

The ten contracts cost $3.50 in total.

**Step 3: know what comes back.** For every deadline or critical date that Revalidata finds, the listing says it gives the date and the consequence of missing it, plus the passage it was read from when one was captured. By the listing's own warning, the reader can miss dates, and the measured rate is published at https://revalidata.com/accuracy.

**Step 4: recognize the tools.** The agent works through the eight tools that the plugin's server offers: `prism_review_contract`, `prism_get_contract`, `prism_list_contracts`, `prism_unlock_contract`, `prism_upcoming_deadlines`, `prism_buy_credits`, `prism_get_account` and `prism_send_feedback`.